**Worked example: a REVIEW.md for AI pull request review**

Anthropic's "The AI-native SDLC playbook" (Louis Claxton, August 21, 2026) has the tech lead write the policy for Claude's pull request (PR) reviews in a file named REVIEW.md at the repo root. Its sample reads:

```markdown
# Review instructions

## Passes
Run three passes and tag each finding with its pass:
- Bugs: logic errors, broken edge cases, subtle regressions
- Security: injection risks, authentication gaps, PII in logs
- Compliance: the change matches spec.md, plan.md and our design principles

## What Important means here
Reserve Important for findings that would break behavior, leak data
or breach a policy. Style and naming are nits.

## Cap the nits
Report at most five nits per review; summarize the rest as a count.

## Do not report
Generated files under src/gen/ and anything CI already enforces.
```

Consider how this policy sorts a review. An authentication gap that would leak data is tagged Security and ranked Important. A poorly chosen variable name is a nit, meaning a minor finding. If a review turns up eight naming problems, five at most are written out and the remainder appear as a number. A problem in a file under `src/gen/`, or one that CI already enforces, is left unreported.

None of these findings approves the change. The playbook says separation of duties survives because the agent that wrote the code has no way to approve it. A human approves through branch protection after reading the findings, and the PR history logs findings, fixes, ratings and approvals, which makes the PR the audit record.

To judge whether the setup works, the playbook tracks two leading indicators: time to first review, which should fall to minutes, and the share of review comments resolved without a human touching the branch. The lagging indicator sets defects and vulnerabilities caught before merge against those that escape to production.